**Q: I've been told the Claude for Manufacturing intake skill won't guess at tolerances, even with the drawing in hand. Is that right?**

That is correct. The customer-inquiry-intake skill, which extracts details from an incoming request for quotation (RFQ), tells Claude: "Never infer a tolerance from a drawing". The same rule covers a photograph of a drawing, such as a phone photo of a marked-up print.

A related rule governs the `specs` entries in the intake. The skill does not permit a `specs` entry that has no source reference, so each specification recorded has to point back to where it came from in what the customer sent.